**Q: Swapped my model to `claude-sonnet-5` and now I'm getting 400s. I'm not using any thinking budget. The only tuning I do is a custom temperature. What broke?**

The custom temperature is a known cause. In Claude Sonnet 5, a non-default value for any of three sampling parameters returns a 400 error: `temperature`, `top_p`, or `top_k`. Anthropic lists this among the changes to watch when migrating from Claude Sonnet 4.6.

The condition is that the value differs from the default, so the fix is to stop sending your custom `temperature`. Check the rest of the request as well, because a non-default `top_p` or `top_k` triggers the same 400 error in Sonnet 5.